A medical writing lead has a backlog of study plans, safety write-ups and procedure documents, and wants to know which ones Claude could draft.

Anthropic's Claude Science product guide assigns this adjacent document and regulatory work to Cowork and Microsoft 365, with qualified human review before anything enters a regulated record. It lists protocol and synopsis drafting against the sponsor shell, the sponsor's template, and CSR (clinical study report) section drafting from TLFs (tables, listings and figures). For submissions, it lists CTD (Common Technical Document) module authoring and gap analysis against current guidance. Also listed are SAE (serious adverse event) narrative drafting and quality control, and medical information response drafting. The last group is SOP (standard operating procedure) drafting, deviation write-ups and inspection-readiness summaries.